Five people were flagged for approval in a review of an analytics subscription, and the lawyer handling it finds two routing drafts on file. She asks how much is still outstanding before she briefs the marketing team.

Three escalations remain. The arithmetic comes from the stakeholder-summary skill in the commercial-legal plugin, part of Anthropic's claude-for-legal repository. Its reconciliation step uses two counts. N is the number of approvers the review named, with each name counted once. M is the number of drafts that the `escalation-flagger` skill has produced since the review was written, each naming one approver. If N approvers were named and M drafts exist, then (N − M) escalations have not been routed.

The subtraction is needed because `escalation-flagger` routes one finding at a time, while a single review can name several approvers.